A clinical research associate has drafted the background, design and population parts of a trial protocol, and now needs the part that says how the treatment is actually given and when it is stopped. In the clinical-trial-protocol skill, a Claude Code skill in Anthropic's anthropics/healthcare GitHub repository, that work belongs to Step 3, "Clinical Protocol Intervention Details." Step 3 is a subskill that generates the intervention-specific Sections 6-7 of a clinical study protocol. It adds intervention administration, dose modifications where they apply, preparation and handling, randomization and blinding, compliance monitoring, and discontinuation procedures to the protocol foundation from Step 2. The skill's README warns that its protocols are preliminary only and do not constitute FDA or IRB determination or approval, so the associate's draft still requires professional consultation.